**Reading the warning before letting Claude control a powerful app**

"Can change system settings" appears when Claude asks to control System Settings. "Can run commands on your computer" appears for terminals and IDEs, including Terminal, iTerm, VS Code, and Warp. "Can open, change, or delete any file, and run apps and scripts" appears for Finder. Each message tells the user what approving a far-reaching app would allow. They are the broad-reach warnings in the per-session approval prompt of computer use, the Claude Code CLI feature for macOS 14 and up that Team and Enterprise plans have in public beta.